An individual ecosystem test project for the Anthropic SDK for TypeScript has two jobs in its own files: hooking the common cases into its test runner or harness, and covering its particulars (module resolution, runtime-specific uploads, extra compiler flags). The rest is written once for all projects. SDK calls, which rely only on web-standard globals and signal failure by throwing, are kept in `shared/cases.ts`. The `@ts-expect-error` checks compiled by each project are kept in `shared/type-tests.ts`.